**Briefing: The Limits of an Assessment from the aia-generation Skill**

*For counsel and system owners using the ai-governance-legal plugin in Anthropic's claude-for-legal repository*

The aia-generation skill produces an AI impact assessment (AIA), a record of what an AI system does, who is affected if it errs, what oversight exists, and whether it is okay to deploy. The skill states four things it does not do.

**Approval.** The skill does not approve a deployment. A human signs the assessment.

**Mitigation design.** It describes what needs mitigating, and engineering designs the fix.

**Conformity assessment.** The document does not constitute any regulatory conformity assessment. Where a regime such as the EU AI Act requires a formal one, that is a separate exercise, and it calls for external legal review and technical documentation beyond what the skill produces.

**Privacy review.** An AIA is no replacement for a PIA, the assessment that asks whether personal data is handled lawfully. When personal data is involved, the skill's instruction is "Run both." Claude flags running `/privacy-legal:pia-generation [system name]` in parallel, if the privacy plugin is installed.

A related boundary concerns regulatory follow-up. An assessment may reveal new obligations, for example that a system is high-risk under the EU AI Act or that a new sector rule applies. In that case aia-generation hands off to the reg-gap-analysis skill, and that skill tracks the gap. Tracking the gap and completing a required conformity assessment are separate from the AIA itself.